Before a team meeting, a data scientist starts a 100-question test of her document question-answering pipeline. The progress bar crawls, and she wonders whether something is broken.

A slow bar is normal for the end-to-end evaluation in the Claude Cookbook's retrieval augmented generation (RAG) guide, published July 2, 2024. In one recorded run, Claude 3 Haiku generated answers and Claude 3.5 Sonnet judged them. Each question in the 100-question set took roughly 5 to 6.5 seconds. The log printed running accuracy along the way:

```
Processed 30/100 questions. Current Accuracy: 0.6000
```

That 0.6000 was a partial score after 30 questions, and absolute values will differ on current models. The guide warns that full evaluations take a while and may hit rate limits depending on usage tier. She can skip the full end-to-end evaluation to conserve tokens.